# Worked example: a slow report tool on an HTTP MCP server

A developer in an interactive Claude Code session asks Claude to call a reporting tool on an HTTP Model Context Protocol (MCP) server. The tool needs about eight minutes and sends no progress after it starts responding.

**With default settings.** At two minutes, the call from the main conversation moves to a background task, and Claude carries on with other work. At five minutes without a response or progress, the call fails, because five minutes is the default idle limit for HTTP, SSE, WebSocket, and claude.ai connector servers. A stdio server would have had 30 minutes, and IDE or SDK in-process servers have no idle limit.

**The fix.** The developer adds this field to the server's configuration entry:

```json
"timeout": 900000
```

The value is in milliseconds, here 15 minutes, and must be at least 1000. Since it exceeds the idle limit, this server's calls can now stay silent for 15 minutes. It is also a hard cap: a call ends at 15 minutes even if the server is reporting progress, and any `MCP_TOOL_TIMEOUT` value is overridden for this server.

**An alternative.** Setting `CLAUDE_CODE_MCP_TOOL_IDLE_TIMEOUT` to a larger millisecond value, or to `0` for no idle limit, would also have kept the call alive.

**The second run.** The call again goes to the background after two minutes, and Claude gets the report when it ends at about eight. Had the call come from code in Code Mode, it would have waited up to ten minutes before becoming a background task, so the code would have received the result itself.